The policy-monitor skill in the privacy-legal plugin of Anthropic's claude-for-legal GitHub repository handles a COPPA footprint, which covers an operator of a service directed to children under 13, by diffing practice against two notices. These are the direct notice to parents and the online notice (16 C.F.R. § 312.4). The sweep flags outputs that imply new data categories collected from children, new third-party disclosures, or changes to the verifiable-parental-consent mechanic.